**Q: What does the tax-prep skill in Anthropic's small-business plugin do when some transactions are still uncategorized?**

A gate before Step 2, the tax-materials step, says not to calculate anything until the books in scope are settled. If items are still open, Claude is told to say what they are and what they do to the tax number. The skill's example: "Eleven transactions are still uncategorized, totalling USD 6,800. Until those are coded, your estimate could be off by roughly USD 1,500 either way. Categorize them, or tell me to proceed and I'll state it as an assumption." If the owner proceeds anyway, the open items become a stated assumption in the deliverable rather than a footnote.